# How to make your first List Memories call on Amazon Bedrock with curl

These steps read the memories in one memory store through the beta Claude API on Amazon Bedrock.

**1. Set your variables.** You need `AWS_REGION`, `AWS_ACCESS_KEY_ID`, `AWS_SECRET_ACCESS_KEY` and `AWS_SESSION_TOKEN`. Put the store's ID in `MEMORY_STORE_ID`. That ID is a string beginning with `memstore_`, and it fills `memory_store_id`, the only path parameter of the endpoint.

**2. Send the request.** The route is `GET /anthropic/v1/memory_stores/{memory_store_id}/memories`. The command below authenticates with AWS SigV4 signing:

```bash
curl https://bedrock.$AWS_REGION.amazonaws.com/anthropic/v1/memory_stores/$MEMORY_STORE_ID/memories \
    -H 'anthropic-version: 2026-10-21' \
    -H 'anthropic-beta: managed-agents-2026-04-01' \
    --aws-sigv4 "aws:amz:$AWS_REGION:bedrock" \
    --user "$AWS_ACCESS_KEY_ID:$AWS_SECRET_ACCESS_KEY" \
    -H "x-amz-security-token: $AWS_SESSION_TOKEN"
```

The `--aws-sigv4` option names the region and `bedrock`, `--user` supplies the access key ID and secret access key joined by a colon, and the session token travels in the `x-amz-security-token` header. The two Anthropic headers are both optional on this endpoint: `anthropic-version` is a string and `anthropic-beta` is an array of beta names.

**3. Check for more results.** The command above sends no `page` query parameter, which is how you ask for the first page. Look at `next_page` in the JSON response. When it holds a string such as `page_MjAyNS0wNS0xNFQwMDowMDowMFo=`, repeat the call with that string as the value of `page`.

**4. Stop at `null`.** A `next_page` of `null` means that no results remain, so you have read the whole listing.